**I heard the change-request skill in Anthropic's Operations plugin advises a rollback plan even when you're sure the change will work. True? Any other advice?**

True. The change-request skill, in the anthropics/knowledge-work-plugins repository, offers three tips, and one is to always have a rollback plan: "Even if you're confident, plan for failure." Another is to be specific about impact. "Everyone" is not an impact assessment, while a statement like "200 users in the billing team" is one. The third tip is to communicate early, which the skill explains with the words "Surprises create resistance. Previews create buy-in."